A library consortium hosts its catalog agents in a Kubernetes namespace where a policy caps how much memory a workload may claim. Raising the cap needs a committee vote that won't happen before the upgrade date.

Self-hosted Claude Managed Agents 0.20.0 gives clusters with a memory-capping quota or policy two choices. One is to allow 6 GiB for each server. The other keeps the old limits on memory and session size by setting `server.resources.limits.memory` to `4Gi`. With neither in place, the server doesn't start.

The consortium can take the second path in the new copy of `cma-server-values.yaml`:

```yaml
server:
  resources:
    limits:
      memory: 4Gi
```

This is a chart value, so it goes outside `server.config`. The trade-off is that the session size limit stays where it was.